**Questions and Answers About Typefully's Tools in Claude**

*What is Typefully, and how many tools does it bring to Claude?*
Typefully is a social media scheduler listed on Claude's marketplace. Its listing names 24 tools, the operations Claude can use once the integration is connected.

*How many connections does a workspace with several accounts need?*
One. The listing says that a user connects once and Claude can then manage every social media account in that user's Typefully workspace.

*Which tools deal with drafts?*
Five have "draft" in their names: `list_drafts`, `get_draft`, `create_draft`, `edit_draft`, and `delete_draft`.

*Are there tools for the queue, media, or tags?*
Yes. The queue tools are `get_queue` and `get_queue_schedule`. Media is covered by `create_media_upload` and `get_media_status`, and tagging by `create_tag`.

*What are the engagement tools called?*
There are four: `list_engagements`, `create_engagement`, `get_engagement_parent`, and `engagements_detach_engagement`.

*Which tools mention social sets or the user?*
The term "social set" appears in `list_social_sets` and `get_social_set_details`. A further tool is named `get_me`.

*Does any tool name a particular platform?*
Only `linkedin_resolve_linkedin_organization_from_url` does. Typefully itself covers six platforms, namely X (Twitter), LinkedIn, Substack, Threads, Bluesky, and Mastodon, and none of the other five appears in a tool name.